Tomás maintains an internal helpdesk bot for a school district. His server already holds a valid token, yet he is unsure how to tell Zoom who is speaking, who should receive the reply, and which account it belongs to.

The Team Chat skill of the partner-built Zoom plugin, in Anthropic's knowledge-work-plugins repository, answers this with one Chatbot API call: `POST https://api.zoom.us/v2/im/chat/messages` with a bearer token. Four fields make up the JSON body. `robot_jid` is the bot's JID, its identifier, read from the `ZOOM_BOT_JID` environment variable. `to_jid` and `account_id` come from the webhook payload, as `payload.toJid` and `payload.accountId`. `content` holds the message itself.

```javascript
const response = await fetch('https://api.zoom.us/v2/im/chat/messages', {
  method: 'POST',
  headers: {
    'Authorization': `Bearer ${accessToken}`,
    'Content-Type': 'application/json'
  },
  body: JSON.stringify({
    robot_jid: process.env.ZOOM_BOT_JID,
    to_jid: payload.toJid,           // From webhook
    account_id: payload.accountId,   // From webhook
    content: {
      head: { text: 'Build Notification', sub_head: { text: 'CI/CD Pipeline' } },
      body: [{ type: 'message', text: 'Deployment successful!' }]
    }
  })
});
```